A junior marketer at a furniture retailer has finished designs to send to Facebook, and she worries that pushing them from the command line will set them running before her manager has looked.

With the QuickDesign CLI, `meta publish` publishes designs as Meta ads in the PAUSED state, so they arrive paused rather than running. The command takes `--account` for the ad account, `--page` for the Facebook page and `--design` for the design, and `--wait` is optional. Publishing runs as a job, and `publish-status <jobId>` polls it if she did not wait.

```bash
quickdesign meta publish --account … --page … --design … --wait
quickdesign meta publish-status <jobId>
```

The `meta accounts` and `meta pages` commands show which ad accounts and pages are connected.